`SDKWorkerShuttingDownMessage` in the TypeScript Agent SDK is emitted on graceful worker teardown. It lets remote clients show why the worker exited, so they need not wait for a heartbeat timeout. Its `reason` is a short snake_case string that the host CLI sets, such as `"host_exit"` or `"remote_control_disabled"`. Act on the message only when streaming live: a resumed session replays past instances, and those should be ignored.

```typescript
type SDKWorkerShuttingDownMessage = {
  type: "system";
  subtype: "worker_shutting_down";
  reason: string;
  uuid: UUID;
  session_id: string;
};
```